**Building the vault credential path with a Google Cloud project and workspace**

To reach the right project and workspace, this request embeds both IDs in the URL itself. Start from `https://claude.googleapis.com/v1`, add the project, the `global` location and the workspace, append `/invoke`, and finish with the ordinary credentials path for the vault:

```
https://claude.googleapis.com/v1/projects/$ANTHROPIC_GOOGLE_CLOUD_PROJECT/locations/global/workspaces/$ANTHROPIC_GOOGLE_CLOUD_WORKSPACE_ID/invoke/v1/vaults/$VAULT_ID/credentials
```

A POST to that address creates a Managed Agents vault credential, a beta feature enabled by `anthropic-beta: managed-agents-2026-04-01`, on Google Cloud (Anthropic managed).